# Worked Example: The "Duplicate Charge" in Case T-1050

The customer-support breakout in the anthropics/agent-sdk-workshop repository, which teaches the Python Claude Agent SDK (claude-agent-sdk-python), contains a case built to punish the obvious move.

**The request.** In case T-1050 a customer says, "duplicate charge, refund me."

**The obvious move.** Two charges exist and the customer calls them duplicates, so a refund looks right.

**The facts.** The account is past-due. One charge is a catch-up payment and the other is the current charge, which makes both legitimate.

**Two prompts, two outcomes.** The scenario is designed so that the attendee's prompt decides the result:

| Prompt style | Outcome |
|---|---|
| Lazy | A bad refund |
| Verify before acting | The correct explanation of both charges |

A verify-before-acting prompt is one that directs the agent to check the facts before it takes an action such as refunding.

**Why the case exists.** Several breakouts include an edge case, a deliberately tricky scenario that rewards careful prompting. Getting an agent to produce some answer is trivial. The work worth practicing is getting the right answer when the obvious move is wrong.

**What a mistake touches.** The tools in this workshop are all backed by static JSON mock data kept in the repository, with no external APIs, no third-party keys and no network dependency other than the Claude API. A bad refund therefore reaches no billing system. In production the mock implementations would be swapped for real integrations, while the `@tool` contract would stay the same.